Lucas is a cloud engineer at an insurance company that uses Claude Platform on AWS. He copied a command for viewing memory stores from a friend's notes, but it points at `api.anthropic.com` with a bearer API key, and what he has are AWS credentials.

On Claude Platform on AWS, the beta List Memory Stores call goes to a regional AWS host and is authenticated with SigV4, the AWS request-signing method:

```bash
curl https://aws-external-anthropic.$AWS_REGION.api.aws/v1/memory_stores \
    -H 'anthropic-version: 2026-10-21' \
    -H 'anthropic-beta: agent-memory-2026-07-22' \
    --aws-sigv4 "aws:amz:$AWS_REGION:aws-external-anthropic" \
    --user "$AWS_ACCESS_KEY_ID:$AWS_SECRET_ACCESS_KEY" \
    -H "x-amz-security-token: $AWS_SESSION_TOKEN" \
    -H "anthropic-workspace-id: $ANTHROPIC_AWS_WORKSPACE_ID"
```

The region appears twice, in the hostname and in `--aws-sigv4`. His access key and secret go in `--user`, the session token goes in `x-amz-security-token`, and `anthropic-workspace-id` carries the workspace ID. The version and beta headers match those sent to the Claude API directly.